# Opening a push subscription in the MCP Events extension

The Model Context Protocol (MCP) Events extension, defined in SEP-3415 (created 2026-10-05, status Final), lets a client receive upstream events over a long-lived request. The SEP is a historical record of the accepted design, and the current MCP specification holds the authoritative requirements.

A push subscription begins with the JSON-RPC method `events/stream`. On Streamable HTTP the client POSTs the request to the MCP endpoint, and on stdio it writes the request to stdin.

```json
{"jsonrpc":"2.0","method":"events/stream","id":1,"params":{"name":"email.received","arguments":{"from":"*@anthropic.com","redact_pii":true},"cursor":null,"maxAgeMs":300000,"heartbeatMs":15000}}
```

The `heartbeatMs` field is optional and only suggests how often the server should send keepalive messages.

Two outcomes are possible. An invalid subscription (`NotFound`, `Forbidden`, `InvalidParams` or `Unsupported`) gets an immediate JSON-RPC error, and no stream opens. A valid one is confirmed by `notifications/events/active`, which reports a `cursor`, a `truncated` flag and the heartbeat interval that the server granted.

```json
{"jsonrpc":"2.0","method":"notifications/events/active","params":{"cursor":"historyId_99840","truncated":false,"heartbeatMs":15000,"_meta":{"io.modelcontextprotocol/subscriptionId":1}}}
```

After confirmation, each occurrence arrives as `notifications/events/event`. Its params hold `eventId`, `name`, `timestamp`, `data`, `cursor` and `_meta`. These notifications travel as SSE `data:` frames on Streamable HTTP and as newline-delimited JSON on stdout for stdio.

The value `1` under `io.modelcontextprotocol/subscriptionId` is the `id` of the original request. Every `notifications/events/*` message repeats it in `params._meta`, using the correlation key that the core protocol defines for subscription streams. A client with several open streams reads this value to decide which subscription a message belongs to, which matters most on stdio, where all streams write to one stdout.